**`ant` CLI 2.18.0 and deployment refusals**

Version 2.18.0 of the `ant` CLI avoids a false refusal in `ant apply`, the command that manages Claude API resources from files. Some older versions read the `async_tools` field in the deployment response as an edit and refuse a deployment nobody touched. From 2.18.0 on, the command refuses a deployment that was paused or unpaused since its last apply, including one the server paused after a failed run.